Denying reads to the home directory in Anthropic Sandbox Runtime (srt) also affects two directories that are normally writable without being listed. `~/.npm/_logs` and `~/.claude/debug` lose that convenience once a `denyRead` entry covers them, unless an `allowRead` entry under the deny re-opens them. To keep them writable, name them explicitly:

```json
{
  "filesystem": {
    "allowWrite": ["~/.npm/_logs", "~/.claude/debug"]
  }
}
```

The other paths srt makes writable with no entry are `/tmp/claude` and the child process's stdio.